**Q: I put a flag right after `claude` and ahead of `remote-control`, assuming it would act as a global option for every session that gets started. Claude Code complained. Was my assumption wrong?**

For the flag that Claude Code named, yes. The message reads:

```
`<flag>` before `remote-control` is not carried over to the sessions Remote Control starts
```

Here `<flag>` is replaced by the flag you typed. It means that this flag, placed ahead of `remote-control` on the command line, does not reach the sessions that Remote Control starts. A command shaped like `claude <flag> remote-control` therefore doesn't hand that option down. Don't count on those sessions running with the named flag in effect.